**What a reader needs to choose between Claude API latency configurations**

Choosing between a setup that holds today's cost and one that spends more means asking how long each takes, how good its answers are, what each task costs, and how many runs support those figures. If a target was set, one more question is whether the setup reaches it. The answers make up the standard description of a configuration in a Claude API latency comparison: seconds, quality, cost per task, run count and target status.